"Enterprise App Deployment (Account-Wide Install / Approval)" is a Zoom plugin guide in Anthropic's knowledge-work-plugins repository, and it includes a specific instruction for the case where users cannot get to a Zoom app: "If users are blocked, check account admin Marketplace policies." The advice is the last of the guide's three common fix patterns, following those on audience and install flow and on approved scopes.